**`prompt.id` is unique per user prompt event in Claude Code telemetry, right? My join from `user_prompt` to `api_request` is returning duplicate rows.**

It isn't unique per event. `prompt.id` links the events produced while Claude Code processes a prompt, but several `claude_code.user_prompt` events can share it. When Claude Code takes a prompt from the queue during a running turn, it logs a `user_prompt` event with `delivery.mode` set to `mid_turn`, and that event carries the `prompt.id` of the turn in progress.

A join on `prompt.id` therefore repeats the turn's rows once for every `mid_turn` event. Restrict the `user_prompt` side of the join to events that have no `delivery.mode` attribute, and the duplicates go away. The `delivery.mode` attribute requires Claude Code v2.1.324 or later.